**Worked example: narrowing a hotel choice with the Brek plugin for Claude**

A traveler wants a hotel room that includes breakfast and can be cancelled if plans change. She opens the Claude marketplace on claude.com, finds the plugin named Brek - Hotel Wholesale Booking, and selects "Add to Claude". The plugin's purpose is searching and comparing hotels that have public and private wholesale rates.

A tool is a named function that a plugin provides for Claude to use. The Brek plugin has three of them:

```
search_accommodations
get_accommodation_details
get_accommodation_offers
```

Judged by their names, the three tools line up with the stages of her decision.

1. **Finding candidates.** She asks Claude for hotels at her destination. Hotel search is the task that matches the name `search_accommodations`.
2. **Looking at one property.** She picks a hotel and asks to know more about it. Brek's marketplace listing says that the plugin helps travelers inspect property details, which corresponds to `get_accommodation_details`.
3. **Comparing rooms.** She asks which room offers the hotel has. Comparing room offers is another use that Brek's listing names, and it fits `get_accommodation_offers`.

Her two requirements fall among the terms that Brek says the plugin helps travelers review: breakfast, refundability and cancellation. She checks each offer for whether breakfast is included, whether the payment is refundable and what the cancellation terms are, and she keeps the offers that meet her needs. The booking itself is completed on brek.com.